Giving an agent its task and later approving one of its tool calls are the same kind of operation in Claude Managed Agents (beta): each puts an event into the session. Reading is separate and goes through `client.beta.sessions.events.stream(session.id)` in the TypeScript SDK, which yields agent and status events. Nothing that happened before the stream opened is delivered on it, so it has to be live before the message goes out. The `user.message` and the `user.tool_confirmation` then both travel in the `events` array of `client.beta.sessions.events.send(session.id, { events: [...] })`.